**`reply_mode` accepts an object, never a bare string**

`reply_mode`, the Claude Tag setting for how Claude takes part in a Slack channel, names its mode in the `type` field of an object:

```json
"reply_mode": {"type": "automatic"}
```

The Claude Tag API refuses three malformed forms with `400`: a string such as `"automatic"`, an object with no `type`, and an object whose `type` is unknown. Channels and workspaces both refuse them. The known types are `automatic`, `mention_only`, `always_awake` and `thread`. The API is in beta for Claude Enterprise organizations only.